**Trimming old messages to keep a story short**

An interactive fiction app shortens the player's early messages before each new request, a home-made way to keep long adventures compact. It sends Claude's thinking blocks, the parts of a response that hold the model's reasoning, back with the history. On Claude Sonnet 5.5 the requests went through. On Claude Sonnet 5.6 they return a 400 error saying "bound to a different conversation".

When a thinking block is sent back, the API checks that the system prompt, tools, and messages before it haven't changed. The shortened messages fail that check, and on Claude Sonnet 5.6 a Messages API request that fails it returns this error by default.

The same request might succeed on Claude Sonnet 5.5, so clean runs there prove little. Developers should check whether their code edits earlier turns before switching models.